**Required context: uploading existing policies to Claude**

Uploading the organization's existing policies is the required context when Claude drafts a nonprofit AI policy. Suitable documents include data privacy or security policies, a code of ethics or values statement, a whistleblower policy, donor privacy policies or a donor bill of rights, employee handbook sections on technology use, vendor management or procurement policies, and program overviews. These files help Claude understand the commitments that the organization has already made and the language it uses.